Live events that arrive while a reconnecting Go client is still paging through a Claude Managed Agents session's past events are held in a buffer, provided that the stream is already open. The order is therefore to open first, walk the history with `ListAutoPaging` second, and begin tailing with `stream.Next()` last. The opening step, which precedes the listing, is this Go SDK call to `StreamEvents`:

```go
stream := client.Beta.Sessions.Events.StreamEvents(ctx, session.ID, anthropic.BetaSessionEventStreamParams{})
defer stream.Close()
```